**Removed a skill from the org library in Claude Enterprise. Can I get it back?**

No. Removing a skill from the organization library can't be undone. The action permanently deletes the skill along with every one of its versions, and it does so for everyone in the organization. Members who had the skill turned on lose it right away. This sets removal apart from most of the settings that govern creating and sharing customizations, which you can change and change back freely. Before removing another one, review it and consider who depends on it.